While piloting Claude Desktop on 3P at a publishing house, an administrator notices that most editors connect to Microsoft 365 through a system account picker, but a few are taken to their web browser. She would prefer those sign-ins to stop with a failure so that she can find the machines that were set up incompletely.

The local Microsoft 365 connector uses the OS identity broker, the operating system's built-in Microsoft sign-in component, for its own Microsoft Entra sign-in. Where the broker is unavailable, on Linux or on a Windows or macOS device that lacks it, the connector falls back to the system browser. That fallback explains what the few editors saw. To make the connector's sign-in fail instead, she sets `microsoftAuthBroker` to `required`. This setting needs Claude Desktop 1.49585.0 or later.